**Redirects, aiohttp and uploads: which Python SDK release added each?**

Sending file upload requests through the client of Anthropic's Python SDK became supported on 2025-08-05, in release 0.61.0. Projects that want to use aiohttp with the client have had that support since 2025-06-23, when 0.55.0 came out. A request option for following redirects is the oldest of the three: release 0.53.0 introduced it on 2025-06-09 under the name `follow_redirects`.